Staff rosters at a ski resort are built by a fast model that checks with a smarter one on hard weekends. The developer limited those check-ins to two. Now the code that displays the guidance crashes on holiday rosters, because it finds no advice where it expected some.

The limit is `max_uses` on the Claude API's advisor tool (beta, type `advisor_20260301`), which caps how many times the executor model consults the advisor model in one request. When the cap is exceeded, the `content` of the `advisor_tool_result` block is this error object:

```json
{"type": "advisor_tool_result_error", "error_code": "max_uses_exceeded"}
```

That block's `content` is a union, meaning it can take one of several shapes, and the error object is one of its members. The display code should test for `advisor_tool_result_error` before trying to read advice. The cap is counted per request, so it does not total consultations across a conversation.